**`BetaManagedAgentsWorkflowRunErrorEvent`**

`BetaManagedAgentsWorkflowRunErrorEvent` is the workflow run error event in the Managed Agents (beta) session stream of the Claude API. A workflow run is background work that the session's agent starts. The event covers two cases: a run met an error, or an error kept a run from being created. When a run ends with a `result.type` of `error`, this event is emitted before the run's `workflow_run.status_ended`, and both carry the same `error`.